**Argo CD 3.1 as the dividing line for new MCP tunnel releases**

Argo CD 3.1 is the version at which the handling of a new Claude Enterprise MCP tunnel release changes. On 3.1 or later, you put the chart's digest in the Application's `targetRevision`. On earlier versions, you copy the verified chart to a registry that you control and that has immutable tags, and then set the chart's exact version. In either case, the chart is set only once the upgrade's checks have passed.